**Monitoring payment links and reviewing payouts in Claude**

Monitoring payment links and reviewing payout history are two jobs that a Razorpay merchant can do from Claude, and each area has a pair of tools. Payment links have `fetch_payment_link` and `fetch_all_payment_links`, while payouts have `fetch_payout_with_id` and `fetch_all_payouts`. Both pairs are part of the Razorpay plugin in the Claude marketplace on claude.com.